To fetch one Zoom meeting over the REST API, an app needs the meeting ID and a valid OAuth access token. The ID completes the URL `https://api.zoom.us/v2/meetings/{meetingId}`, the token travels in the `Authorization: Bearer` header, and the method is GET. In "Meeting Details with Event Subscription", a guide of the partner-built Zoom plugin for Claude in anthropics/knowledge-work-plugins, this call is made with axios and wrapped in a function named `getMeetingDetails`, used like this:

```javascript
const meeting = await getMeetingDetails('123456789', accessToken);
console.log(`Meeting: ${meeting.topic}`);
```